**One Analytics call for all claude.ai project IDs, or several?**

Two, because the Claude Enterprise Analytics API lists each kind of project separately:

- **Classic projects:** Get Chat Project Usage.
- **Projects in the new projects experience:** `GET /v1/organizations/analytics/projects`.

In both responses, the ID is in `project_id`. The requirements are also shared: your organization needs the Analytics API turned on, and you need the `read:analytics` scope.

These listings include only projects with activity in the period that you ask for, and for classic projects that means chat activity. A project that sat idle during the period won't appear. The IDs are what you send to the project tag endpoints, which are in beta with the header `ce-project-tags-2026-10-09`.